Grasp, a private-market research connector for Claude, includes six tools for reading, querying and exporting tables:

- `grasp_get_table`
- `grasp_list_tables`
- `grasp_get_table_rows`
- `grasp_query_table`
- `grasp_describe_table`
- `grasp_export_table`

These tools match a capability that Grasp's Claude marketplace listing states in words, namely that users can "query and export exhaustive data tables."